To let a Claude Code slash command run only one family of shell commands, an author names that family in a filter rather than opening everything up. Git, npm and docker each have a pattern, shown below as alternative lines, and finer entries such as `Bash(git status:*), Bash(git diff:*)` also work. The opposite extreme, `"*"`, grants all tools and is not recommended by the plugin-dev frontmatter reference. These patterns are values of the `allowed-tools` field.

```yaml
allowed-tools: Bash(git:*)           # Only git commands
allowed-tools: Bash(npm:*)           # Only npm commands
allowed-tools: Bash(docker:*)        # Only docker commands
```